After editing his user settings, Kenji sees a warning in Claude Code, and messages from his other sessions now show up only as notices. He had meant to let them through, but he typed `"allow"`.

The `crossSessionInbound` key recognizes only `"accept"`, `"hold"`, and `"refuse"`. Given anything else, Claude Code warns and then acts according to where the bad value sits. In a user, project, local, or `--settings` file, it counts as a `hold` in that file, meaning a notice appears and the message isn't delivered. If the remaining settings come out to `refuse`, messages are still refused. Correcting or deleting the value clears the hold:

```json
{
  "crossSessionInbound": "accept"
}
```

A typo in managed settings is handled more strictly: Claude Code treats it as `refuse`, discarding messages until an administrator fixes it.